A farm management app on `claude-opus-5-6` starts an irrigation model that takes minutes. Claude tells the grower that the model is running and stops there, calling no tool. The developer's code reads "no tool call" as "task complete" and throws away the model's output when it arrives.

The code is misreading the response. The app uses async tools on the Claude Messages API, where a slow call is first answered with a `tool_result` marked `status: "running"`. When Claude has something to tell the user, it can say it and end its turn while the call is still open. That is normal and doesn't end the work.

The application should keep the job and, when it finishes, send its result in a new `user` message with the original call's ID:

```json
{ "role": "user", "content": [
  { "type": "tool_result", "tool_use_id": "toolu_01", "content": "North field needs water on Tuesday." }
] }
```